# How to Add a Public Helper to anthropic-sdk-rust

In Anthropic's anthropic-sdk-rust repository, a helper is hand-written public code built on the generated client. These steps follow the repository's CLAUDE.md guide.

1. **Place it.** If the helper makes requests, hang it off the resource it belongs to. If it presents something as immutable, hand out no reference that lets the caller change it.

2. **Look for copies.** Much hand-written logic exists more than once, for instance once per way of sending the same request. Any fix you make to one copy goes to the others in the same PR. Better still, share the logic through an internal helper.

3. **Write an example.** A new public helper usually comes with one: a runnable program against a real backend that uses only the public API, takes credentials and configuration from the environment, and contains no debug output or workarounds.

4. **Update the manifest.** Add the example, and any feature or dependency, to `Cargo.toml`, keeping dependencies sorted by name. A dependency of generated code is the exception and is changed in the generator. Then run:

```sh
./scripts/lock
```

5. **Check quickly.** Call the tools directly:

```sh
cargo fmt
cargo clippy
cargo test
```

6. **Check more widely.** `./scripts/lint` and `./scripts/test` also run without the default features. Examples in the README and in doc comments compile as doc tests. Only `tests/resources` needs the mock server; with `SKIP_MOCK_TESTS=true` those tests return at once and check nothing.

CI builds with the oldest supported compiler, given as `rust-version` in `Cargo.toml`.